# Cost Optimization and Latency Optimization Recipes Compared

Two recipes in the Advanced Techniques category of the Claude Cookbooks (anthropics/claude-cookbooks on GitHub) tune an agent by measurement. One targets cost and the other targets speed.

| | Cost optimization | Latency optimization |
|---|---|---|
| Notebook | `cost_optimization/cost_optimization.ipynb` | `latency_optimization/latency_optimization.ipynb` |
| What it works through | A cost optimization checklist | The latency levers |
| Applied to | An agent | An agent |
| Measurements | Pass rate and cost per task | Time to first token, task time and accuracy |
| Goal | The Pareto-optimal configuration | The fastest configuration that clears your quality bar |

Each recipe pairs its efficiency measurements with a quality measurement: pass rate in the cost notebook, accuracy in the latency notebook. Their selection rules differ. A Pareto-optimal configuration is one where neither measure can be improved without worsening the other, so the cost recipe looks at pass rate and cost per task together. The latency recipe treats quality as a threshold set by the developer and picks the fastest configuration that meets it. Time to first token is the wait before output begins, while task time covers the task as a whole.

The same category contains several other recipes. One covers techniques for efficient prompt caching with Claude, and another uses Claude to automate the prompt evaluation process. A JSON mode recipe aims at consistent JSON output, a moderation recipe uses Claude to create a content moderation filter for an application, and a PDF upload recipe parses PDFs and passes them to Claude as text.